The password generator at Lucía's company produced a database password full of `@`, `/` and `#` characters. She has been hand-escaping them to squeeze the password into the connection URL for the Claude apps gateway, and she dislikes having the credential in the URL at all.

The `store` block of `gateway.yaml` has two optional fields for this. `password` accepts any characters and wins over credentials found in the URL, and it is the recommended place for the database credential because it keeps the secret out of `postgres_url`. `username` overrides whichever user `postgres_url` names.

```yaml
store:
  postgres_url: ${GATEWAY_POSTGRES_URL}
  username: gateway_app
  password: ${file:/var/run/secrets/db-password}
```

The `${file:/path}` form resolves to the trimmed contents of the file. It works only as a field's entire value, so it suits `store.password` and would not expand inside a longer URL string.